**Surely a variable defined in Claude's code execution sandbox is still there when my own REPL tool runs next? It's all one conversation.**

One conversation, but two machines. The code execution tool runs in Anthropic's sandboxed container, and your client-side REPL runs in an environment you control. Variables, files and state do not persist from one to the other, in either direction.

To move a result across, the output has to be written explicitly into the later tool call. If the sandbox computes an average of 42.7, the call to your REPL must contain 42.7 itself, not a variable name or sandbox path. These system prompt lines cover it:

```text
- Variables, files, and state do NOT persist between different execution environments
- If you need to pass results between environments, explicitly include outputs in subsequent tool calls rather than assuming shared state
```